**My TypeScript Agent SDK app hung forever waiting on a message I sent mid-turn. We have a `UserPromptSubmit` hook that blocks some prompts. I assumed blocked messages still get a result?**

In this case they don't. If Claude Code picks up your message while another turn is running and the `UserPromptSubmit` hook's output is a block alone, Claude Code drops the message. It never reaches Claude and isn't kept for a later turn. No result arrives for it, and its `uuid` appears in no result's `user_message_uuids`, the list of messages a turn answered.

Since your hook can block messages, put a timeout on waiting for a result that lists a message sent during a running turn. Dropping applies to a plain block only: output that sets `continue: false`, for example, stops the message instead, and you do get a result.